# Questions about AWS role failures in Claude Tag

These answers apply to an AWS role connected through Claude Tag's federated agent access, where Claude signs in by presenting an identity token to `AssumeRoleWithWebIdentity`.

**Claude reported HTTP 502 and `injection failed`. Did AWS reject the sign-in?**
Most often, yes, and if the reason says the sign-in was refused, that settles it. Other endings point elsewhere. When the reason says that no identity token was issued, or that the connection isn't available in this channel, do what it says or check where the connection applies. A reason about the hostname, a public AWS page, the body's size, or chunked signing is diagnosed as an AWS request failing after a successful sign-in.

**Why is there no connection name in the reason?**
The usual form is `injection failed ("<connection name>")`, but the name can be missing, for example where Claude has channel-only access.

**The role works in other channels. What comes first?**
Unless the reason is about an unissued token or an unavailable connection, verify that your rule allows this channel's agent.

**Where is the record of the sign-in?**
CloudTrail holds the role's `AssumeRoleWithWebIdentity` event. Search the US East (N. Virginia) region or a multi-region trail.

**What if CloudTrail shows no new event?**
Allow for delivery delay. After that, unless the reason says the sign-in was refused, Claude may have reused credentials from an earlier sign-in.

**Is HTTP 503 "credential injection temporarily unavailable; retry the request" handled the same way?**
No. Ask Claude to retry after a minute. If this one connection keeps failing that way, confirm that the cloud provider is reachable and healthy, then contact your Anthropic account team.